Someone spots a misleading description on the `estimate_yardage` tool in a knitting-pattern assistant running Claude Fable 5.1. The team insists that ongoing chats see the correction, yet rewriting `tools` in place would invalidate earlier `thinking` blocks under preserved thinking, which ties each block to the tool set that produced it.

A strictly append-only route exists under the `mid-conversation-tool-changes-2026-07-01` beta on the Claude API:

1. Declare the revised tool under a new name, such as `estimate_yardage_v2`, with `defer_loading: true`.
2. Announce the new name with `tool_addition`.
3. Withdraw the old name with `tool_removal`.

The new name is needed because `tool_addition` works by reference and cannot update an existing description. This route is not the recommended one, though. Without `inline-tools-2026-09-15`, freezing the tool's text for the conversation is simpler and preferred; with that beta, the changed definition goes by value.